**Asking a reviewer to include doubtful and minor findings**

A developer wants an automated reviewer to mention a bug even when the model is unsure of it or rates it as minor. Claude Sonnet 5 might withhold findings that it judges to be under a prompt's stated bar, so the request should be explicit. Anthropic's recommended review prompt for coverage begins with wording that does this:

```text
Report every issue you find, including ones you are uncertain about or consider low-severity. Do not filter for importance or confidence at this stage - a separate verification step will do that.
```